The Claude SDK's auto-paginating iterator reads every Claude Managed Agents session in the beta Sessions API by following the `next_page` cursor itself. In Python, with `client` as the SDK client, it is an ordinary loop:

```python
for session in client.beta.sessions.list():
    print(session)
```

The Go SDK offers the same thing as `client.Beta.Sessions.ListAutoPaging()`. The iterator only advances. To get an earlier page, read `prev_page` from the response and send that value as the `page` parameter in your own code.